**Q: Before I rely on it, are there race conditions in the pr-review-crew hard gate? I'm wondering what happens if a reviewer's approval gets dismissed just as the gate is working.**

There is a short window, and the CI README for Anthropic's pr-review-crew quickstart describes it. Two runs of the hard gate (`gate.yml`, which sets the approval check `review-crew / people` through your own GitHub App) can overlap for the same head, and the one that posts last sets the check. For the few seconds between reading approvals and posting, two things can go wrong. A dismissed approval can still count until the next review event, or a waiting check can land after the result. In both cases the next event sets it right.